A session budget in Claude Managed Agents is measured in list cost, which prices a session's consumption at public list rates and is not the customer's contracted price. Negotiated discounts therefore do not delay the pause. The session stops issuing new model requests when the list-price total reaches the cap, and the amount actually billed may be lower than that total.